`:canceled` and `:expired` are the two Message Batch result types in the Claude Ruby SDK beyond `:succeeded` and `:errored`. Like the others, they are Symbols returned by `result.type`. A `case` statement with `when` clauses for the first two types can let both fall to `else` and print `result.type` to show which one occurred.

```ruby
case result.type
when :succeeded
  puts result.message.stop_reason
when :errored
  puts result.error.error.type
else # :canceled or :expired
  puts "[#{entry.custom_id}] #{result.type}"
end
```